**Q: Where is MCP headed on security, tools and SDKs? Can I plan my product around the roadmap?**

Treat it as direction, not a schedule. The Model Context Protocol (MCP) roadmap last updated on 2026-11-16 includes three priority areas that match your question: area 3, "Agent Identity and Enterprise-Ready Security"; area 4, "Improved Primitives"; and area 5, "Improved SDK Developer Experience." These show where the Core Maintainers and Working Groups intend to put their effort. The roadmap describes itself as current thinking rather than a set of firm commitments. Priorities may shift, and individual items may arrive in a different form than described or be deferred. Work that isn't listed may also end up in the release. Avoid making a launch depend on any single roadmap item shipping as written.